**Policy keys in Claude Desktop on cloud providers**

Claude Desktop on AWS, Google Cloud, and Microsoft Foundry, announced in beta on June 22, 2026, has a separate policy key for each surface. A surface here means one of the three parts of the app: chat, Claude Cowork, or Claude Code. Because every surface has a key of its own, the organization decides who gets which one. Anthropic's changelog puts it this way: "Each surface has its own policy key, so you decide who gets what."